**Decision guide: when a step of the siege proof tail goes wrong**

The math-proof plugin's `/math-proof:siege` skill ends each run with a proof tail of draft, refine, select, commit wave and finalize steps in the run directory DIR. A SHORT tail skips refine and select and sends out only DIR/r3_verify.md, the query that checks the draft proof; a FULL tail runs everything. The skill prescribes a response to each of these situations.

**The gate prints `ERROR:`.** The ledger script's command `SCRIPT gate DIR` was malformed. Put DIR first as an absolute path and rerun it. Only then choose: `CONCLUDE` (headline goal settled and certified by two separate verify queries) means SHORT, and anything else, normally `REJECT: …`, means FULL. Record the shape and the gate's line in state.md.

**No wave ever ran (R = 0).** The draft judge, one `math-proof-judge` with the DRAFT BRIEF, is told to work from the summary and ledger.

**DIR/proof.md is missing after the draft step.** Launch the draft judge one more time with an added first paragraph telling it to write the file now. If the file is still absent, stop and report.

**The SHORT tail's verify-only wave gets no answer.** If DIR/r3_verify.answer.md does not exist after the wave's one re-run, continue as a FULL tail from select onward and note "tail: short, then full — no verify answer".

**The SHORT tail's first finalize reply begins "MAIN CLAIM: NOT PROVED".** The certified chain did not survive the verify query. Rename the r3_verify files to r3_verify.first.*, then run select, commit wave and finalize again as in the FULL tail. This happens at most once; the second pass completes finalize whatever the first line of its reply says.